**Short curl test passes, real Claude Code session is blocked**

Source code and XML-style tags are a normal part of Claude Code prompts, and they can match security rules meant to catch cross-site scripting in request bodies. If an organization places a web application firewall or reverse proxy ahead of its LLM gateway, that layer may reject the body, whereas a brief curl request gets through. Two signs identify this cause: the gateway's own logs contain no trace of the request, and Claude Code receives a `403` whose body is HTML, for example `403 Forbidden`.